An online chess platform is leaving one of the two Kubernetes clusters that carry Claude's calls to its tournament database. The engineer's instinct is to uninstall the release straight away.

For a Helm install of a Claude Enterprise MCP tunnel, first confirm that a remaining install serves calls. Then scale the departing one to zero, wait for its gateway pods to be deleted, and uninstall. Use the departing install's own cluster context, and its name if that isn't `mcp-tunnel`:

```bash
kubectl -n mcp-tunnel scale deployment/mcp-tunnel --replicas=0
kubectl -n mcp-tunnel wait --for=delete pod --timeout=330s \
  -l app.kubernetes.io/instance=mcp-tunnel,app.kubernetes.io/component=gateway &&
  helm uninstall mcp-tunnel -n mcp-tunnel
```

The `&&` lets the uninstall run only after the wait succeeds. If the wait times out, check `kubectl -n mcp-tunnel get pods` for a stuck pod before running the commands again. On Argo CD or `kubectl apply`, leave out `helm uninstall` and the `&&` before it.